**Troubleshooting: a PHP Managed Agents event stream hangs or misses early output**

These two problems affect PHP applications that read a Claude Managed Agents session (beta) through the SDK method `$client->beta->sessions->events->streamStream()`.

*Symptom 1: the call to `streamStream()` never returns.*

Cause: PHP's default PSR-18 HTTP client buffers responses. A session's event stream is open-ended, so the buffered client never hands control back.

Fix: build a Guzzle client with streaming switched on and supply it as the transporter (the HTTP client that carries the request) for this one call, through `requestOptions`:

```php
$streamingClient = new GuzzleHttp\Client(['stream' => true]);

$stream = $client->beta->sessions->events->streamStream(
    $session->id,
    requestOptions: ['transporter' => $streamingClient],
);
```

The override is per request. Ordinary calls, `$client->beta->sessions->events->send()` among them, stay on the default client and need no such option.

*Symptom 2: the stream works, but the first events of the agent's turn are absent.*

Cause: the `user.message` event was sent before the stream existed. Delivery starts at the moment of opening, and earlier events are not put on the stream.

Fix: reorder the code so that `streamStream()` runs ahead of `send()`:

```php
$stream = $client->beta->sessions->events->streamStream(
    $session->id,
    requestOptions: ['transporter' => $streamingClient],
);
$client->beta->sessions->events->send(
    $session->id,
    events: [
        [
            'type' => 'user.message',
            'content' => [['type' => 'text', 'text' => 'Summarize the repo README']],
        ],
    ],
);
```

The two fixes are independent. Correct ordering does not help a buffered client return, and a streaming transporter does not recover events that took place before the stream opened, so check for both.